# How to Start a Trademark Triage with `/ip-legal:clearance`

The `clearance` skill belongs to the IP Counsel plugin (`ip-legal`) in Anthropic's anthropics/claude-for-legal repository. It produces flags for attorney review and never declares a mark clear.

**1. Confirm that the request fits.** The skill is meant for three situations: a new trademark has been proposed, someone asks whether a mark is available or wants a knockout search (a quick screen for disqualifying problems), or likelihood-of-confusion factors need assessing before a full professional search.

**2. Check the practice profile.** The profile is a file describing the user's practice, stored at `~/.claude/plugins/config/claude-for-legal/ip-legal/CLAUDE.md`. The skill reads it before running clearance and pulls four things:

- The user's role, from `## Who's using this`. Lawyer or non-lawyer status changes the work-product header on the memo and the non-lawyer gate at its end.
- The "registered in" and "enforce where" jurisdictions, from `## IP practice profile` and `## Enforcement posture`. These serve as defaults when the user names none.
- The integrations, from `## Available integrations`, which determine what searches can run, what the fallback is and what gets attributed in the output.
- The decision posture, from `## Decision posture on subjective legal calls`.

**3. Invoke the skill.** A user who has the details can put the mark, the goods or services and the jurisdictions in quotes:

```
/ip-legal:clearance "APEXLEAF for an outdoor apparel line, planned launch US + EU"
```

A user who prefers to be prompted can run the command bare:

```
/ip-legal:clearance
```

With no argument, the skill asks for the mark, goods, classes and jurisdictions.